Two conditions leave a Zoom refresh token unusable: its lifetime has run out, or it has been replaced through rotation, since every refresh returns a new refresh token and makes the previous one invalid. Either way, the Zoom plugin's OAuth token lifecycle guide, in Anthropic's knowledge-work-plugins repository, says the user has to re-authorize the app. The error the guide lists for both conditions is number 4735, "Invalid refresh token".